While scanning header code for an upgrade from 0.x to the `anthropic` Python SDK 1.x, check the type of each value as well as its name. Literals with a `b` prefix, or variables holding `bytes`, now cause the SDK to raise. Converting them to text before they are passed fixes the break, and the method for that is `.decode()`.

```python
label = b"nightly"
client.with_options(default_headers={"X-Label": label.decode()})
```